**How far back the legacy cost report can reach**

A range in the Claude API's legacy Get Cost Over Time report, available on a Claude Enterprise plan with a `read:analytics` API key, can begin no earlier than 2026-01-01T00:00:00Z. A rolling limit applies too: for the first page of results, the start's UTC day may be at most 456 days before today's UTC day. The start instant is included in the range and must be written in RFC 3339 with a timezone. Every request has to supply it in the `starting_at` query parameter.

```
GET /v1/organizations/analytics/cost_report?starting_at=2026-04-01T00:00:00Z
```